**Q: I want to put a quick web UI on my Claude support bot, but my backend is Node. Is the example chat app tied to Python?**

Only partly. Anthropic's customer support chatbot example builds its interface with Streamlit, and because Streamlit is a Python framework, that layer exists in Python alone. The interface is a `main()` function saved in `app.py`, and you launch it from the shell:

```bash
streamlit run app.py
```

The portable part is the `ChatBot` class, which wraps the calls to the Anthropic SDK: one method generates a message through the Claude API and another processes each user input. You can rewrite that class in any language, so for a Node backend, port `ChatBot` and leave the Streamlit code behind.